# Manually stopping a sandbox in self-hosted Claude Managed Agents

On a self-hosted Claude Managed Agents server, a session's code runs in a sandbox, and pausing the agent does not always halt it. Compromised code is able to freeze its worker and carry on running, with whatever network access the sandbox has. Two situations therefore call for stopping the sandbox yourself: you suspect that it is compromised, or its session has stayed in `pausing` for a minute.

**Prerequisites.** Self-hosted Claude Managed Agents is available on request through your Anthropic account team. If your Claude Console organization already has access, sign in to the Console and switch to that organization. The stop procedure needs an administrator's credential and a terminal, with the same setup that you use to pause an agent.

**Preparation.** Pause the session's own agent before touching the sandbox. That agent can be a coordinator. Without the pause, a new sandbox can repeat the tool call. For a session that has already ended, stopping the sandbox can delete the session's files, so settle beforehand whether to copy them out. The sandbox's code stays active for as long as the copy takes. Memory edits that the worker has not yet uploaded are lost in the procedure.

**The three steps.**

1. Stop the sandbox, using the session's ID in the command for your platform.
2. Force-stop the session's work item, which is the session's entry in the environment's queue.
3. Revoke and replace each credential that was readable from the sandbox.

When the command in step 1 matches nothing, verify the session ID and confirm that you are pointed at the right Docker host or Kubernetes namespace. On Kubernetes, step 1 has an extra part: any pod of the session that shows `Terminating` must be stopped too.